# Questions a network team asks about Claude Code behind an LLM gateway

**Does all of Claude Code's traffic go through the gateway?**
Not all of it. Two checks contact `api.anthropic.com` directly even when inference goes through a gateway: the fast mode availability check and the WebFetch domain safety check.

**What happens if our firewall blocks direct egress to `api.anthropic.com`?**
Inference through the gateway carries on working. Fast mode, however, can report a connectivity error, since its availability check can't reach that host.

**Our logs show `HEAD /api/hello`. What is it?**
Gateways that expose the Anthropic Messages format get this request when Claude Code starts. Its purpose is to warm the connection, and rejecting it is allowed. Clients configured with an HTTP proxy or a client certificate don't send it.

**Why is Claude Code requesting `/inference-profiles`?**
That traffic belongs to the Amazon Bedrock format. Claude Code sends `GET /inference-profiles?type=SYSTEM_DEFINED` to such a gateway. It adds `GET /inference-profiles/{profile}` lookups in the case where the configured model is an inference profile.

**Will one gateway see both of those requests?**
Each request is tied to an API format. The `HEAD /api/hello` probe arrives on the Anthropic Messages format, selected with `ANTHROPIC_BASE_URL`. The inference-profile requests arrive on the Bedrock format, selected with `ANTHROPIC_BEDROCK_BASE_URL` and `CLAUDE_CODE_USE_BEDROCK=1`.

**Can gateway sessions use the HIPAA configuration?**
No. A Claude Code session that passes through a gateway isn't eligible for the HIPAA configuration.